**Q: Vague question, no obvious type. I'd guess Enterprise Search falls back to chat first and puts CRM at the bottom?**

That guess matches the default. When the query type is unclear, the source-management skill in Anthropic's Enterprise Search plugin applies a general priority order of six sources. Chat leads because it is the highest-volume, most real-time source. Email follows for formal communications, then cloud storage for documents and files, wiki/knowledge base for structured knowledge, and the task tracker for work items. CRM, which holds customer data, comes last. As with the skill's orders for specific query types, this default is for weighting results and not for skipping sources.